The Ideals plugin for Claude shows nine document and folder tools on its Claude marketplace page:

```
create_folder
create_folders
get_folder_documents
copy_documents
download_file
get_document_summary
export_document_index
delete_documents
delete_documents_from_recycle_bin
```

Folder creation appears twice, in the singular `create_folder` and the plural `create_folders`. Deletion also has two entries, `delete_documents` and a separate `delete_documents_from_recycle_bin`. The plugin lets users run their Ideals data room from Claude.